For Claude Code users who want lessons on scheduled tasks, headless use, GitHub Actions or Code Review, Claude Academy covers these topics in a pair of lessons: "Scheduled tasks and headless" and "GitHub Actions and Code Review". Both are part of the course "Claude Code in action", and together they form its section titled "Automate repeat work".